Older data falls outside the guarantee. If a prompt reached the Claude API before an organization's enrollment date and an Anthropic reviewer later opens it, an event may show up, or it may not. Only content written on or after enrollment is reliably covered when a human views it. For that reason, the enrollment date is the point to treat as the beginning of dependable coverage under Access Transparency, the feature that reports human access through the Compliance API Activity Feed and makes no promise of being retroactive.